A travel-booking assistant on Claude Sonnet 5.5 receives fare updates from a background job at any moment. The developer's first draft drops each update into the message list wherever the chat happens to be, including after the assistant's plain reply or just before the traveler's next message.

Such updates suit a mid-conversation system message in the Claude API, a `role: "system"` entry in `messages[]` that needs no beta header on this model where the platform supports it. Its position has two rules. It must follow a `role: "user"` message, or an `assistant` message that ends in server-tool use. It must also be the last entry in `messages` or be followed by an `assistant` turn.

So the app holds the update until the traveler writes, then appends it:

```json
"messages": [
  ...history,
  {"role": "user", "content": "Is the morning flight still best?"},
  {"role": "system", "content": "Fares were refreshed just now."}
]
```